**Q: We rolled our Claude Enterprise MCP tunnel back to the old CA. Can the new one be revoked straight away?**

Check your proxies first. After returning to the old certificate authority (CA), a proxy, including one on an added host, might still be serving a certificate from the new CA. Revoking a CA makes requests fail immediately wherever it's still used.

If that could be the case, you have two options. One is to put the new CA's fingerprint on your in-use list, the list of fingerprints that an Owner compares with **Certificates** before revoking. The other is to finish going back to the old CA on each host first. On research preview tunnels in claude.ai, this applies only on release 3.0.0 or later.